Must a sample reply in a Claude role prompt be written out in full? It need not be. For questions about AcmeTechCo IP, a finished sentence is given, while best-practice questions and unclear documents get only a beginning that ends in an ellipsis. The mix appears in the scenario guidelines of AcmeBot, Anthropic's enterprise chatbot example:

```text
- If asked about AcmeTechCo IP: "I cannot disclose TechCo's proprietary information."
- If questioned on best practices: "Per ISO/IEC 25010, we prioritize..."
- If unclear on a doc: "To ensure accuracy, please clarify section 3.2..."
```